Switching from one Claude model to another does not cost an application its ability to show output as it is generated, since every model can deliver a response incrementally. The choice of host is just as open. Microsoft Foundry, both Google Cloud offerings (Claude Models on Google Cloud, Anthropic managed and Google managed), Claude Platform on AWS, Amazon Bedrock and the Claude API itself all provide it. The feature is message streaming in the Messages API. One detail differs on Amazon Bedrock's `bedrock-runtime` endpoint, where streaming is available without plain server-sent events.